**We reach Claude through the Google managed offering on Google Cloud. I was told prompt caching there is still beta and limited to a few models. True?**

Neither part is accurate. On Claude Models on Google Cloud (Google managed), prompt caching through the Messages API has Available status and covers all models. Amazon Bedrock, Amazon Bedrock (bedrock-runtime), and Microsoft Foundry have the same entry. The limit on these four platforms concerns the API: prompt caching is listed for the Messages API alone, with no Managed Agents row. The Beta label belongs to prompt caching on Managed Agents, which is listed for the Claude API, Claude Platform on AWS, and Claude Models on Google Cloud (Anthropic managed). With the Messages API, you opt in using `cache_control`.